**`mcpToolTimeoutSec` left unset (Claude Desktop on 3P)**

`mcpToolTimeoutSec` is the managed-configuration key (since version 1.37937.0) for the per-call MCP tool timeout in Claude Desktop on 3P, the third-party deployment. When it is unset, calls time out after 180 seconds in the Claude tab and have no timeout in Code. On the device, forms, approvals and transfers for servers in `managedMcpServers` do not count toward the limit, up to an hour a call. Calls to user-added local servers also end after 30 minutes without progress.